**I'm new to this. If I hook my Jump account up to Claude, I'm assuming Claude could edit my contacts or delete a meeting by mistake. Is that right?**

No. According to Jump's listing in the Claude marketplace, the Jump connector is read-only: nothing is created, changed or deleted. Claude can read three kinds of material, namely your meeting data, your contacts and your documents, and this is the same data that you already see when you use Jump, the AI platform for advisors and financial professionals. All access is also scoped to your authenticated Jump account, meaning the account you signed in with sets the limits of what Claude can reach.